# Code review: grouping subagent output in a TypeScript Agent SDK app

The change under review files each assistant message under the subagent task that produced it. `tasksByToolUseId` is the app's own map, filled from the `tool_use_id` on task events.

```typescript
if (message.type === "assistant" && message.parent_tool_use_id) {
  const task = tasksByToolUseId.get(message.parent_tool_use_id);
  task.messages.push(message);
  task.messages.sort((a, b) => a.timestamp.localeCompare(b.timestamp));
}
```

**The lookup breaks on resume.** When a tool call resumes a subagent, the task events carry the `tool_use_id` of the resuming call. The subagent's messages keep the `parent_tool_use_id` of the call that first started it, so the pair stops matching. Match on `agent_id` instead. It equals the `task_id` on the subagent's `task_started` and other task events, and a resume leaves it unchanged. Main-thread messages don't have it. On output from a nested subagent, it names the nested subagent and not the subagent that spawned it. The field needs Agent SDK v0.3.292 or later.

**The sort is unsafe.** `timestamp` records, in ISO 8601, when the content finished generating according to the producing machine's clock. Use it for display and never for ordering. Several assistant messages from one API turn can share a `message.id` while each has its own `timestamp`.

**The sort also assumes an optional field.** An `SDKAssistantMessage` guarantees `type: "assistant"`, `uuid`, `session_id`, `message` (an Anthropic SDK `BetaMessage` with fields such as `id`, `content`, `model`, `stop_reason` and `usage`) and `parent_tool_use_id` (`string | null`). The rest may be absent: `error`, `aborted`, `agent_id`, `timestamp`, `context_usage`, `usage_report`, `user_message_uuid`, `user_message_uuids`, `resume_reason` and `supersedes`. Without a `timestamp`, display the time of receipt.

The suggested version uses a map filled from each task event's `task_id`:

```typescript
if (message.type === "assistant" && message.agent_id) {
  tasksByTaskId.get(message.agent_id)?.messages.push(message);
}
```